An easy ticket may come back labeled with no record of deliberation, while a harder one includes a summary of how Claude got to its answer. Both outcomes are normal, because Claude is free to skip thinking when a ticket is simple. Python code that collects these summaries from a Claude API `message` should therefore accept an empty result:

```python
thinking_blocks = [
    block for block in message.content if block.type == "thinking"
]
```

The summaries are turned on by the request setting `thinking: {"type": "adaptive", "display": "summarized"}`.